**Q: Someone told me the model behind Claude Code never actually reads my text, only numbers. True?**

True. In Lydia Hallie's July 7, 2026 article on Claude Code, the first thing that happens to a request on the server is tokenization. The text is split into pieces, and each piece is mapped to an integer from a fixed vocabulary the model was trained with. In the article's illustrative example, `const` might map to 1978 and `await` might map to 4293. From that point on the prompt is an array of integers, and the model never sees it as plain text.